Developers who want to see how their Claude connectors perform, or who want to get a connector listed, gained tools for both on June 8, 2026. From that date they could monitor connector performance across Claude products and submit connectors to Claude's directory in-app. Anthropic announced these capabilities in a post titled "Observability for developers building connectors". A connector, in this context, is built on the Model Context Protocol (MCP).